**Claude Sonnet 5.6 to Claude Opus 5.6. Same version number, so is refusal handling something I can ignore?**

No. Planning for refusals and setting up a fallback are on the Claude Opus 5.6 migration checklist for every starting model, with no exception for Claude Sonnet 5.6 or Claude Opus 5.5. Decide what your application does when Claude Opus 5.6 declines a request, and have the fallback in place before launch. One related item applies to your starting point: code coming from Claude Sonnet 5.5 or Claude Sonnet 5.6 must replace any Sonnet model it names as a fallback or as an advisor, so an existing fallback setting may need a different model.